**Why Campfire selected Claude**

Campfire, an accounting software provider, evaluated multiple AI models and selected Claude for three advantages, as Anthropic's case study recounts. First, Claude showed superior performance in Campfire's own internal benchmarks. Second, Anthropic provided technical support and implementation blueprints that accelerated product development. Third, Anthropic's established trust in the industry was essential for Campfire's security-conscious accounting and finance customers.